A busy office manager who doubles as the plant's software admin will follow setup instructions literally, click by click. An extra step that sounds plausible but doesn't exist would leave him stuck. The custom-connector skill in Anthropic's Claude for Manufacturing plugin tells Claude to quote setup steps word for word from the file `reference/known-systems.md`. Steps for the plugin's four supported connectors come from that file's setup-steps table. Steps for a vendor-published MCP, such as Limble's or Onshape's, come from its "Vendor-published MCP" table. Claude is told never to paraphrase a row and never to add a step the row does not contain. The skill names two additions to avoid: "install it from the connector directory" and "sign in and authorise." What the office manager receives should match the table row for his system.